Homeowners talk to a renovation planner for months, and the history fills with stale price lookups and settled decisions about tile. The developer is unsure whether to shrink it automatically, at the end of each room, or by deleting clutter.

Claude Platform has a feature for each option. Threshold compaction is automatic: when the conversation reaches a token threshold, the API summarizes older context inside the request. On-demand compaction, a Messages API feature, is triggered by your application: when it asks, Claude writes a summary that replaces the earlier messages. That fits a "kitchen finished" milestone that only the app knows about.

Context editing, also a Messages API feature, clears rather than summarizes. It removes selected content, such as old tool results or old thinking blocks, as the history grows, which suits the outdated price lookups.